Every request inside a Claude API Message Batch carries two things: a label for telling it apart and the settings of the message to generate. With the PHP SDK, one array holds both. The model, token limit and conversation (`model`, `maxTokens`, `messages`) sit in an inner array under the key `params`, while the label sits beside it under `customID`.

```php
$batch = $client->messages->batches->create(requests: [
    ['customID' => 'req-1', 'params' => [
        'model' => 'claude-opus-5-6',
        'maxTokens' => 1024,
        'messages' => [...],
    ]],
]);
```